**MCP TypeScript SDK v2: why pass a function instead of a server object, and when does it run?**

The function is a server factory. It builds an `McpServer`, registers the tools on it and returns it. `serveStdio` calls the factory once per connection, and `createMcpHandler` calls it once per HTTP request, so a process can create many server instances.

```typescript
function createServer(): McpServer {
  const server = new McpServer({ name: "example-mcp-server", version: "1.0.0" });
  // server.registerTool(...) calls go here
  return server;
}
```

The complete example in Anthropic's mcp-builder skill keeps its upstream API client, the `apiRequest` function, outside the factory at module scope. Every server instance that the factory builds shares that one client.